**Which identifier does a memory update take?**

*The agent saved a wrong deploy day in `/project/schedule.md` in our Claude Managed Agents memory store. Can I update it by passing that path?*

`memories.update` finds its target by the memory's `mem_...` ID, and the path doesn't select anything. On an update, `path` is one of the things you can change: the call mutates an existing memory's `content`, its `path`, or both. With `mem` as the memory object you got from listing or retrieving, the Python SDK call is:

```python
client.beta.memory_stores.memories.update(
    mem.id,
    memory_store_id=store.id,
    content="Deploys happen on Thursdays.",
)
```

By contrast, `memories.create` is the operation addressed by path. A memory store (public beta) is the persistent collection of text files that holds these memories, and once a store is archived its memories can't be updated.